An organization on a Claude Enterprise plan that wants usage metrics for each of its connectors can fetch them as a list of rows, where every row describes a single connector. The rows have the type `BetaAnalyticsConnectorActivity` and arrive in the response's `data` array. The Claude API call that produces them is the beta Get Connector Usage endpoint, `GET /v1/organizations/analytics/connectors`. Callers need an API key with the `read:analytics` scope. They may also send an `anthropic-version` header, but that header is optional on this endpoint.